**Q: My manager wants to know what we'd measure if we adopted the quoting skill in Claude for Manufacturing. Does it suggest any metrics?**

It names three. The quote-build skill, which produces make-to-order quotes from an intake form, comparable prior jobs and cost history, lists its metrics as quote turnaround, hit rate and the unbid book. They appear with the skill's description of its place in Chain 1, the plugin's RFQ-to-quote chain, in a single line: "Quote turnaround; hit rate; the unbid book." That line carries the three names only, with no target values attached to them.